**Review comments: workarounds that the Anthropic Java SDK made unnecessary**

*Context: a Java service first written against an alpha of the Anthropic Java SDK (`anthropic-sdk-java`), whose initial commit shipped as 0.1.0-alpha.1 on 2024-12-09. The pull request raises the dependency to 0.7.0.*

**On the file-loading utility.** This class reads each file into memory before handing it to the client. Version 0.7.0 (2025-03-06) began accepting `InputStream` and `Path` for file params, so the stream or the path can be passed directly.

**On the image and PDF downloader.** The service fetches remote files only to forward them to Claude. URL source blocks for images and PDFs were added in 0.5.0 (2025-02-27), and they let a request point at the file's URL.

**On the empty params objects.** Several calls build a params object with nothing in it. Since 0.5.0, the object can be omitted when the call has no required params. Keep it wherever a param is required.

**On the null checks before setters.** Nullable fields have accepted null or an optional since 0.1.0-alpha.7 (2025-01-14). This applies to nullable fields only. That alpha also allowed arbitrary JSON for top-level body params and exposed getters for the `JsonField` of body params, which replaces the custom body-patching code here.

**On the hand-built union values.** A discriminated union is a type whose variant is identified by a marker field. Version 0.1.0 (2025-01-31) added helpers for variants that have one required property. Use them for those variants, and leave variants with several required properties as they are.